**Q: Our config file has a comment that says "most powerful Claude model" and a blank where the ID should go. What belongs there?**

Put `claude-fable-5-2` in that field. That is the model ID for Claude Fable 5.2, and several everyday phrasings lead to it: "fable", "fable 5.2", "most capable model" and "most powerful". Copy the string exactly, because a guessed or hand-built ID causes an API error. Claude Fable 5.2 is an active model with a 1M context window and 128K max output. To confirm those limits live, ask the Models API, the Claude API endpoint that describes each model, through the Python SDK:

```python
m = client.models.retrieve("claude-fable-5-2")
m.display_name
m.max_input_tokens   # context window
m.max_tokens         # max output tokens
```